**Vaults as the source of MCP credentials**

A vault, in Claude Managed Agents (beta), is a collection of credentials that you register once and reference by ID. It is how a Model Context Protocol (MCP) server gets authenticated: the vault is named when a session is created, not when the agent declares the server. In the Python SDK, with `agent`, `environment` and `vault` already created:

```python
session = client.beta.sessions.create(
    agent=agent.id,
    environment_id=environment.id,
    vault_ids=[vault.id],
)
```

The agent definition therefore stores no secrets and stays reusable, while every session is free to bring its own credentials.